**Q: Our platform team wants our Ruby services to authenticate to Claude with federated identity. Does the SDK support that, and can the token exchange be aimed at one particular workspace?**

Yes to both, in consecutive releases of the Anthropic Ruby SDK. Version 1.37.0, released on 2026-05-04, added Workload Identity Federation, interactive OAuth and auth profiles to the client. It also added support for setting headers via the environment.

Workspace targeting arrived the next day. Version 1.38.0 (2026-05-05) allowed targeting a workspace for OIDC federation token exchange. Version 1.37.0 has Workload Identity Federation but predates that option, so your team should require 1.38.0 or later to get both.